The advisor and orchestrator strategies, as covered in Anthropic's webinar "Building on the Claude Platform: Claude Fable 5 and model orchestration patterns," divide work among Claude models by role. Fable or Opus plans and delegates, and Sonnet and Haiku execute. The session teaches developers to apply these strategies, which includes knowing when this division of work should be used.